For the administrator, terminal login on a self-hosted Claude Managed Agents server means three actions that let developers use the `ant` CLI under their own identity. First comes the registration of a native ("public") application in the identity provider. Next, two fields go into the issuer entry, which is the provider's entry under `auth.issuers` in the settings file:

```yaml
login_client_id: 0oa1b2c3d4e5f6g7h8i9
login_scopes: [openid, cma-server.access]
```

These values are examples. The last action is restarting the servers.